**How to move Claude Desktop to the Latest channel, and what happens if you move back**

Claude Desktop has two release channels, meaning two streams of app builds: Stable and Latest. These steps follow Anthropic's changelog entry of November 17, 2026, which introduced Latest.

**Step 1: Confirm that your installation qualifies.** Latest is offered in Claude for Mac and in Claude for Windows. It is not offered if you installed the app from the Microsoft Store, and it is not offered on a computer where IT has set a Claude policy. If either exception describes your setup, the channel is unavailable to you.

**Step 2: Understand the cost of returning.** Read this before you switch, because going back is not an instant reversal. When you change the channel from Latest to Stable, Claude Desktop holds on to the Latest build that is already installed. It stays on that build until a newer Stable release comes out. During that wait you receive no Stable updates, and that includes any security fixes.

**Step 3: Change the setting.** Open the desktop app's settings and go to the System page. Open the Release channel menu and select Latest.

**Step 4: Expect occasional rough edges.** Anthropic warns that Latest builds can be less reliable.